`skipWebFetchPreflight` is a Claude Desktop managed configuration key tied to the WebFetch domain check. From v6.6395.0 (2026-11-17), it could be overridden: where `disabledBuiltinTools` listed `WebFetch`, Code sessions skipped the domain check whatever `skipWebFetchPreflight` said. In that case, the Firewall allowlist in Setup no longer listed `api.anthropic.com` as needed for the check.